A property-management startup set its review files to last 4,000 days. Months later, a teammate reran Terraform, and the number now reads 2,555, though nobody meant to touch it.

The cause is a missing value on the second run. The startup uses customer-owned storage on Amazon S3, which Enterprise Frontier Safeguards (EFS, in beta on Claude Platform) provides so that data sits in a bucket in your own cloud account. In the Terraform setup file, `review_expiry_days` sets when Safety Case files and your team's responses expire. Any apply that omits it returns to the default of 2,555 days, about 7 years. The fix is to pass `review_expiry_days` with 4,000 on every apply. This matters for existing data too, because a new number applies to files already in the bucket, and a lower one can expire older files.